The Haiku coding block and the Opus checkpoint block both raise call rates for the beta advisor tool on the Claude API, but they enter the executor's system prompt differently. The Haiku block is a substitute: it takes the place of Anthropic's standard suggested timing and advice blocks, and it fits a Haiku executor such as Claude Haiku 4.5 running predominantly coding or write-task workloads. The Opus block is an addition, placed in the system prompt when an Opus executor is under-calling the advisor on your workload.